**`prefer1m` and `modelPrefer1mContext` in Claude Desktop on 3P**

`prefer1m: true`, combined with `supports1m: true` on an `inferenceModels` entry in Claude Desktop on third-party (3P), shows the model as one picker entry whose new conversations use the 1M context window. `supports1m` belongs only on models for which the deployment accepts 1M-token requests.

```json
{
  "inferenceModels": [
    { "name": "<model-id>", "supports1m": true, "prefer1m": true }
  ]
}
```

Setting `modelPrefer1mContext` to `true` has that effect on every entry that sets `supports1m`. When discovery fills the picker from a gateway, it covers every model the gateway marks as supporting 1M.